Platform availability for fallback credit redemption, where a retry on a fallback model redeems a token from a refused Claude request, is beta everywhere it is offered. That covers the Claude API, Amazon Bedrock, Amazon Bedrock (bedrock-runtime), Claude Platform on AWS, Microsoft Foundry, and both the Anthropic managed and Google managed versions of Claude Models on Google Cloud. The Google managed version and Amazon Bedrock have no workspaces, so they bind the token to your caller identity.